Halfway through a release-planning conversation with Claude Code, Tomás remembers that his team published a deployment plugin in a GitHub repository he has never registered. He doesn't want to leave the session to set it up.

He can stay where he is. Inside a Claude Code session, `/plugin install` with the `--marketplace` flag adds the marketplace (the catalog that lists the plugin) and installs the plugin in a single step:

```text
/plugin install deploy-helper --marketplace your-org/plugins
```

Two conditions apply. The in-session form needs Claude Code v2.1.275 or later, and the source after `--marketplace` can't contain spaces when it is given in a session, so a local folder path with a space in it isn't accepted there. Tomás gives `deploy-helper` by itself, without adding `@` and a marketplace name.